An email or a LinkedIn URL on its own cannot be used to search Common Room's Prospector, so a new person whose row offers only that receives the label "not looked up". A row with both a full name and a company domain can be searched, and if nothing is found it is kept and labeled as such. In List Mode of the Common Room plugin's prospect skill, Claude runs that search by `fullName` and `companyDomain` on `ProspectorContact`.